**Troubleshooting: Claude cannot find a file that your shell tool just created**

*Symptom.* An application on the Claude Messages API provides its own shell tool and also includes the code execution tool. The shell tool writes a file, and a following code execution call reports that the file is missing.

*Cause.* Two separate machines are involved. Code execution runs in Anthropic's sandboxed container. A client-provided tool, meaning one your application runs itself, such as the Bash tool or a custom REPL, runs in an environment you control. Files, variables and other state do not cross between them. On any model that supports code execution, `claude-opus-5-6` included, Claude can sometimes choose the wrong tool or behave as though both machines share state.

*If you never added code execution.* Check whether the request includes web search or web fetch. These tools switch on code execution automatically, which places a second execution environment beside your shell.

*Fix.* Describe the separation in the system prompt:

```text
When multiple code execution environments are available, be aware that:
- Variables, files, and state do NOT persist between different execution environments
- Use the code_execution tool for general-purpose computation in Anthropic's sandboxed environment
- Use client-provided execution tools (e.g., bash) when you need access to the user's local system, files, or data
- If you need to pass results between environments, explicitly include outputs in subsequent tool calls rather than assuming shared state
```

*A related symptom that is not a fault.* A response may show a code execution call with no result when Claude called one of your client tools alongside it. Run your tools and return their `tool_result` blocks. The sandbox result then comes in a later response.